**What are my options for turning on SharedArrayBuffer for the Zoom Meeting SDK on the web?**

SharedArrayBuffer, JavaScript's shared-memory API, requires cross-origin isolation. The Meeting SDK Web reference in the partner-built Zoom plugin (Anthropic's knowledge-work-plugins repository) compares five methods:

| Method | Type | Custom headers required | Best for |
|---|---|---|---|
| Cross-Origin Isolation | Permanent | Yes | Production |
| Credentialless headers | Permanent | Yes | Production with third-party content |
| Document-Isolation-Policy | Permanent | Yes | Chrome/Edge 137+ with iframes |
| Service workers | Permanent | No | GitHub Pages, static hosts |
| Chrome Origin Trials | Temporary | No | Testing only |

The first three need custom HTTP headers and the last two do not. Only Origin Trials is temporary.